**`hostname -I` for Claude Science SSH connections to WSL**

`hostname -I` shows Ubuntu's address inside Windows Subsystem for Linux (WSL). When Claude Science is connected to Ubuntu in WSL over SSH and Claude can't connect, run it in Ubuntu to check the address:

```bash
hostname -I
```

The connection also depends on the Ubuntu window. Keep it open or minimized while Claude works, and open Ubuntu again after a restart.